**Isn't Claude Code a terminal-only thing? I do most of my work in an IDE.**

It isn't limited to the terminal. Claude Code is an agentic tool for coding with Claude, and it works both in your terminal and in your IDE. Working mainly in an IDE is no reason to rule it out. Among Anthropic's products, Claude Code is the one to choose when the job is writing code with Claude in your development environment. It is also one of the three places that plugins are made for, together with chat and Cowork. A plugin is a shareable package of skills, connectors, and more.